**Messages start failing in an SSH remote session that uses host credentials**

When messages begin to fail in an SSH remote session of Claude Desktop on third-party (3P) 20.12914.0 or later, and Claude Code authenticates with AWS or Google credentials stored on the Linux or macOS host, one cause to check is an expired sign-in. The fix is for the user to repeat the sign-in on that host, since renewal is beyond what Claude Desktop can do. Administrators should also confirm that the machine can reach the hosts the AWS or Google sign-in relies on. Both conditions belong to the mode called sign-in on the host.